**Replacing the allowlist without overwriting a newer change**

An organization's IP allowlist can change between the moment a client reads it and the moment that client replaces it. The beta IP Allowlist API in the Claude API guards against losing such a change with a version string. The response from `GET /v1/organizations/ip_allowlist` includes an opaque version of the allowed ranges, and sending that value with the replace keeps the replace from overwriting anything changed after the read. The field holding the value is `ip_ranges_version`.